Pluto is a fictional company that serves as the running example throughout the Claude Academy course "Deploying Claude Enterprise with Confidence." Each of the five Claude Enterprise rollout decisions (Structure & Identity, Access, Governance, Spend, and Visibility) is shown on Pluto first, so learners see it applied to a concrete organization before they make it for their own.